Priyanka builds an agent for a lab's data analysts. One instruction package lists the environment it needs in its header, yet the model follows the steps unaware of those requirements, because her loading tool removes the header first.

With Agent Skills, she can deliver the full `SKILL.md` file, YAML frontmatter included. The frontmatter may hold fields that are useful at activation time. The `compatibility` field, for example, notes environment requirements that could inform how the model executes the skill's instructions.

Full-file delivery is the natural outcome of file-read activation, in which the model opens the raw `SKILL.md` with its standard file-read tool. It is also a valid choice for a dedicated activation tool such as `activate_skill`, which takes a skill name and returns the content. Priyanka keeps her tool and has it return the whole file.